Not every Inference hooks endpoint has to make decisions. Each governed request already delivers the conversation transcript to your server in a signed `POST`, so a Claude Enterprise organization can use the endpoint purely to capture transcripts in real time. The recipe has two steps: reply `{"action": "allow"}` whatever the content, then store the frame (the payload received) once the reply has gone out. A server built this way is an always-allow server, used for archiving rather than policing.